Two weeks into his job at a biotech company, Tobias watches a colleague pull scientific figure templates into a Claude conversation. He assumes the trick is reserved for senior staff with a special account and keeps browsing for templates by hand.

What his colleague uses is the BioRender integration for Claude, and it is available to all BioRender users with an active account. To authenticate the connection, Tobias has to log in with his own BioRender credentials. Once connected, he can search BioRender's templates and his own files directly from Claude. One exception may apply to him as a company employee: some workplaces need an admin to turn BioRender on first. If that is the case at his company, his first move is to ask the admin, and then he can open BioRender in the connectors directory and sign in.